A brewery's C# inventory assistant lets Claude pick tools freely while staff chat about stock, then requires the reorder tool once a manager confirms. The developer asks whether that switch is safe for a conversation that includes Claude's earlier thinking, and what it does to caching.

The setting is `tool_choice` in the Claude API, spelled `ToolChoice` in C# and Go and `toolChoice` in Java and PHP. On models with preserved thinking, changing it leaves thinking blocks valid, unlike edits to the tools, the system prompt or an earlier message, which can lead to a 400 error.

The change does invalidate the messages prompt cache. The cache order is `tools` → `system` → `messages`, so the cached tools and system prompt sit ahead of the affected level. Where `tool_choice` has to vary mid-conversation, the developer should consider placing cache breakpoints (`cache_control` markers) before the point where it varies.